**An internal gateway that blocks thinking recovery**

Application teams behind a company gateway try to send `"drop_block"` so their Claude API requests survive a history edit, but validation refuses the unfamiliar key. They also cannot inspect or repair whatever the gateway alters in transit, and those alterations count as edits under preserved thinking. The gateway restores their control with three pass-throughs: `anthropic-beta` values sent on unmodified, `thinking.block_binding` sent on unmodified, and `input_transformations` (the beta response field reporting drops) returned.